**Scoping Okta federation more finely than the Client ID**

Sometimes an Okta service app's Client ID is not the right basis for deciding which tokens a Workload Identity Federation rule accepts for the Claude API. Finer control takes two steps. On the Okta side, open the authorization server's **Claims** tab and define custom claims for the access token. On the Anthropic side, match them in the federation rule through its `claims` map or through a `condition` written in Common Expression Language (CEL).